# Questions about required and optional fields in Agent SDK tool outputs

These answers apply to the Claude Agent SDK for TypeScript and cover MCP (Model Context Protocol) resource reads and git worktrees.

**Which tool name returns the contents of an MCP resource?**
The tool is `ReadMcpResourceTool`, and its output type is `ReadMcpResourceOutput`.

**Can I count on getting text back from it?**
No. The result has a `contents` array in which each item is guaranteed only a `uri`. The strings `text`, `blobSavedTo` and `mimeType` are optional on every item. At the top level, next to `contents`, there is an optional `error` string.

**Does entering a worktree always report a branch?**
It does not. `EnterWorktreeOutput`, returned by the `EnterWorktree` tool, guarantees `worktreePath` and `message`, and leaves `worktreeBranch` optional.

**How do I learn whether the worktree was kept after an exit?**
Read `action` in the output of the `ExitWorktree` tool. It has two possible values, `"keep"` and `"remove"`.

**What else does an exit always report?**
`ExitWorktreeOutput` always includes `originalCwd`, `worktreePath` and `message`. Because `worktreePath` is a required field on both the enter and exit outputs, an app can read it from either without a presence check.

**Where do discarded changes show up?**
They appear in two optional numbers on the exit output, `discardedFiles` and `discardedCommits`. The remaining optional fields there are the strings `worktreeBranch` and `tmuxSessionName`.

**Is there an `error` field on the worktree outputs as well?**
Neither `EnterWorktreeOutput` nor `ExitWorktreeOutput` declares one. Of the three types discussed here, only `ReadMcpResourceOutput` has `error`, so a handler for the worktree tools works from `message` and, on exit, `action`.